Priya, a platform engineer at a logistics company, wants Claude to look up shipment status in Slack by calling the company's internal shipping API. That API only accepts access tokens minted by the company's own OAuth 2.0 server, and she has been wondering how Claude could obtain one.

Claude Tag's federated agent access has a connection type for this case, called an authorization server connection. The flow has three steps. Claude presents a short-lived identity token to the OAuth 2.0 authorization server that Priya's organization runs. The server hands back one of its own access tokens. Claude then calls the shipping API with that access token.

Priya's team sets it up on the **Federated agent access** page, under **Claude Tag** in the admin settings sidebar, in the **Authorization servers** section. An organization Owner, or an admin with full Claude Tag management permission, has to make the connection.